**Q: How long can a dynamic workflow run last in Claude Managed Agents, and can I make it stop sooner?**

A run, meaning one execution of the multi-agent workflow that the agent writes, has a lifetime of 24 hours by default. The agent can set a shorter one, and you request it through the system prompt:

```text
Give the run a one-hour time limit.
```

Choose a limit a few times longer than the work should take, and keep it under 24 hours. For a job that you expect to finish in 15 or 20 minutes, the one-hour line above fits that rule. This applies to agents in Managed Agents (beta) whose `multiagent` block uses the `multiagent_20261001` type with `workflows` enabled.